**`WorktreeRemove` does not run for finished subagents or workflow agents**

The Claude Code `WorktreeRemove` hook cleans up worktrees that your `WorktreeCreate` hook created, but it has an exception. When a subagent or a workflow agent finishes, Claude Code leaves in place the worktree (isolated working copy) that `WorktreeCreate` made for that agent, and `WorktreeRemove` is not run. Deleting those directories is your job once the work in them is done.